A successful `tools/list` call against the Zoom Whiteboard MCP gateway does not settle whether an app can execute Whiteboard tools. The Zoom plugin's `zoom-mcp/whiteboard` skill (anthropics/knowledge-work-plugins) raises this about one authentication method, which it says can reach the gateway and list tools while still needing separate validation of execution for the app and its Whiteboard scopes. For that reason the skill advises starting with user OAuth. The exception is an app already proven to mint and execute with the required scopes. The method in question is S2S OAuth, meaning server-to-server OAuth.